Two co-founders of a young startup noticed that Anthropic's London developer event seemed to have an extra date attached, and one asked the other why a conference would need a follow-on day. The explanation Anthropic gave was about numbers. Demand to attend Code with Claude in person, it said, far exceeded its expectations.

Anthropic responded by adding a second day, called Code with Claude: Extended, so that more people could have access to the event experience. That added day was reserved for independent developers and early-stage founders. The London edition, Code with Claude London: Extended, was dated 20 May 2026.